**Breakpoint slots and how they are spent**

Breakpoint slots cap how many prompt cache breakpoints a Claude API request can hold, and the cap is 4. Each explicit `cache_control` marker on a content block uses a slot. Automatic caching, switched on by the top-level `cache_control` field, needs one as well. If explicit markers occupy all 4, adding the top-level field leaves it no slot, and the API answers with a 400 error.